Usage limits on the Claude Team plan are per member; they are not applied to the team as a whole. Each team member has their own set of limits. If one person reaches the usage included with their seat, the limits of the other members are unaffected, and those members can continue to use the service.